**What Claude Tag's features add up to**

Connections, memory and channel instructions, untagged replies and routines are separate Claude Tag features with a combined effect. Used together, they do three things: they give Claude the team's context, they let colleagues shape the work that Claude does, and they keep Claude working toward a goal for weeks rather than for only one request.